**Example response of Get File Metadata**

The Claude API's Get File Metadata endpoint, `GET /v1/files/{file_id}`, has an example response with HTTP status 200. It describes a PDF named `document.pdf`, with a size of 102400 bytes and `downloadable` set to `false`. The `type` field holds the value `"file"`.

```json
{
  "id": "file_011CNha8iCJcU1wXNR6q4V8w",
  "created_at": "2025-04-15T18:37:24.100435Z",
  "filename": "document.pdf",
  "mime_type": "application/pdf",
  "size_bytes": 102400,
  "type": "file",
  "downloadable": false,
  "expires_at": "2025-05-15T18:37:24.100435Z"
}
```